**Which chains can the TRES-to-DeBank balance check handle?**

The `tres-asset-balance-validation` skill in the TRES Finance plugin for Claude Code lists sixteen supported EVM platforms: Ethereum, Arbitrum, Optimism, Polygon, Base, Avalanche, Binance, Gnosis Chain, zkSync, Fantom, Celo, Berachain, Linea, Scroll, Sonic and HyperEVM. Being on an EVM platform is one of three conditions for validation; the wallet also needs a `0x...` address and `isExchange: false`. Wallets on non-EVM chains such as Bitcoin, Tezos and Tron are not validated, since the skill supports only EVM-compatible wallets and attributes that scope to a DeBank limitation.